A Team or Enterprise admin who captures user prompts from Cowork may find model replies in the OpenTelemetry export without having selected them. This is the default from Claude Desktop version 1.17377 onward: where events include the text of user prompts, they include the text of model responses too. The behavior holds even if the category meant for response text, `assistantResponses`, is missing from the content capture configuration.